**Prefill: definition and reassembly**

Prefill is the Claude Messages API term for developer-written text in an `assistant` message that closes the `messages` list. Position matters, since an `assistant` message found earlier in the list doesn't count. Models that accept prefills (Claude 4.5 and earlier, unless retired) carry on from that text, which fixes how the response starts, for instance in a set format or with no preamble. Only the continuation comes back, so the complete text has to be assembled. In Python, where `message` is the response:

```python
prefill = "The answer is ("
continuation = next(block.text for block in message.content if block.type == "text")
full_text = prefill + continuation
```